# Worked example: an incident investigation with a Claude Code artifact

When Anthropic announced artifacts for Claude Code on June 18, 2026, it reported that debugging had been one of the most common use cases in its internal testing. An artifact is a shareable web page that Claude Code builds from a session and republishes as the work moves. Anthropic's typical debugging case runs in this order.

**Before standup.** An engineer starts an incident investigation. A request that Anthropic suggests for SRE and on-call engineers fits this moment:

> "Turn this incident into an artifact — timeline, suspect commits, error spike from our monitoring — and republish as I work through it."

**First publish.** Claude Code works through the logs and publishes a page with a timeline, the suspect commits and an error-rate chart. An incident page can draw on several places at once. Anthropic describes one that joins a failing test and its underlying function from the code, an error spike from a connected monitoring tool, and the session's root-cause reasoning.

**Sharing.** The engineer sends her team the link from the page header.

**While the investigation continues.** Claude republishes the page twice with the latest information. Whenever an artifact is updated, the open page refreshes in place, so teammates see each update as soon as it is published.

**At standup.** Team members and stakeholders are looking at the same view with the same context. Anthropic says this removes the need to "walk us through what the agent found."

**Afterward.** In Anthropic's suggestion for SRE and on-call roles, the incident page grows during the investigation and becomes the postmortem.